**Personal API keys and organization membership**

A personal key on Claude Platform is an API key linked to a user's account, and it carries that account's permissions. Its life is tied to the user's membership: when the user is removed from the organization, the key stops working. One scoped to the organization is accepted as an Admin API credential, so an admin script that authenticates this way loses access once that user is removed.